**Q: Why would a Claude Code cloud session ask my permission just to read an artifact? Our environment has networking switched off, if that matters.**

It does matter. In a cloud session without network access, which for a cloud environment means the **None** level, Claude Code can ask for your approval before the Artifact tool reads an artifact (a live page published on claude.ai). This is in addition to any prompt your permission mode or rules already call for.

Who may approve depends on where you're working. In auto mode, the classifier that reviews actions can approve the read instead of you. A Cowork session is the exception, because there the approval is yours alone.